The colleague who set up a hotel housekeeping planner's agent stack has left, and her successor finds several Compose files in the directory plus a nonstandard project name. He has to roll back self-hosted Claude Managed Agents on Docker Compose and needs his commands to target the complete stack.

Two environment variables in his terminal handle this. `COMPOSE_FILE` must name every file when the stack uses extra Compose files. The list includes `docker-compose.yml` itself and any `docker-compose.override.yml`. For a base file plus an egress file, it looks like this:

```bash
export COMPOSE_FILE=docker-compose.yml:docker-compose.egress.yml
```

A custom project name goes in `COMPOSE_PROJECT_NAME`. With a project called `housekeeping`, for instance:

```bash
export COMPOSE_PROJECT_NAME=housekeeping
```

He sets both in the terminal where he runs Compose commands, before stopping or starting anything.